A 3L gave one-word answers during setup, uploaded nothing, and now finds that her exam forecasts could apply to anybody's course. The cold-start-interview skill of the law-student plugin, in Anthropic's claude-for-legal repository, explains the cause: every command in the plugin reads from the configuration that the setup interview writes. When that configuration is generic, the output is generic too, meaning a default outline format, a default drill intensity, and exam forecasts calibrated to no one's actual classes.

The remedy the skill gives is to tell the plugin how she really studies: whether she prefers drill-me or explain-to-me, her subjects, her professors, and what she avoids. Specific answers and more uploaded materials, such as outlines, graded essays and old exams, make the outputs match her classes more closely. Running `/law-student:cold-start-interview --full` takes her through the whole interview.